**Q: Nearly every line in our Claude logs shows `end_turn`. Is that a limit we keep hitting?**

No limit is involved. `end_turn` is the most common `stop_reason` in the Claude Messages API, and it means Claude completed its response naturally. You can use the output. In Python with the Anthropic SDK:

```python
client = anthropic.Anthropic()

response = client.messages.create(
    model="claude-opus-5-6",
    max_tokens=1024,
    messages=[{"role": "user", "content": "Name three sorting algorithms."}],
)
if response.stop_reason == "end_turn":
    for block in response.content:
        if block.type == "text":
            print(block.text)
```

One exception applies if you use async tools: a tool call may still be running at the moment `end_turn` arrives. The code above doesn't wait for such a call, so an application with async tools has to send that result once it is ready.